Cache read pricing in Claude API prompt caching, which applies to cache hits and refreshes, depends on the model, so one number cannot describe all of them. The standard rate is 0.1x the base input price. Claude Opus 5.6, Opus 5.5, Sonnet 5.6 and Sonnet 5.5 use 0.05x. Claude Fable 5.2, Mythos 5.2, Fable 5.1 and Mythos 5.1 use 0.025x. Every other model stays on the standard multiplier.